Users of a kitchen-renovation estimator hear about the agent's first question but never its second or third. The developer's repeat filter remembers the identifier nested inside each notification, so every later pause in the same run looks like something already handled.

A Claude Managed Agents webhook, the signed POST that Anthropic sends on a resource state change, has two fields called `id`:

| Field | Example | Meaning |
|---|---|---|
| top-level `id` | `whe_9d5c1f7e...` | The event; same value as the `webhook-id` header, unchanged on retries |
| `data.id` | `session_01XYZ...` | The resource's ID; deprecated |

The filter was keyed on the session instead of the event. With the Python SDK, where `event` comes from `client.beta.webhooks.unwrap()`, the filter uses `event.id`. The session lookup uses neither `id` field:

```python
session = client.beta.sessions.retrieve(event.data.session_id)
```